`BUCKET_PROJECT_ID` stands for a Google Cloud project holding a bucket or key for Enterprise Frontier Safeguards (EFS, beta), and it may differ from the project that calls Claude. Run this command for each project that will hold a bucket or the optional encryption key:

```bash
gcloud services enable \
  storage.googleapis.com cloudkms.googleapis.com iam.googleapis.com \
  --project=BUCKET_PROJECT_ID
```

Every project the platform uses, whether for calling Claude or for storage, must also be linked in Anthropic's Verification Portal.